To have Claude answer a Messages API request without reasoning through it first, a developer has to opt out explicitly, since that reasoning, named thinking, is on by default. Opting out is possible on some models and not on others, because each Claude model accepts its own set of values. Managed Agents offers no opt-out, as thinking is always on there. On a model that does accept it, the Messages API setting is:

```text
thinking: {"type": "disabled"}
```